Every grant proposal at a nonprofit consultancy passes through a hand-written loop: the model drafts, a second call critiques, and a script decides whether to try again. The developer wants to retire that loop and wonders whether choosing a particular model would give her a non-beta replacement.

Outcomes in Claude Managed Agents do this job. An outcome tells a session what "done" looks like, a grader with its own context window scores the work against a required markdown rubric, and the agent revises until it passes or runs out of iterations. Model choice does not change the status. Outcomes are in beta on every model, whether she picks `claude-opus-5-5`, `claude-sonnet-5-5` or `claude-haiku-4-5-20251001`. With the `managed-agents-2026-04-01` beta header set, she sends this event to the session:

```json
{
  "type": "user.define_outcome",
  "description": "Write a grant proposal for the literacy program",
  "rubric": { "type": "file", "file_id": "file_01..." },
  "max_iterations": 5
}
```